**Request-headers mode for a Claude Desktop bootstrap server**

Request-headers mode authenticates the device or a service account, rather than the user, to a Claude Desktop bootstrap server, the HTTPS endpoint that returns configuration as JSON. The credential is a static `Authorization: Basic …` or API-key header, or a short-lived token that a script on the device fetches from a secrets manager. The MDM keys are `bootstrapUrl` plus `bootstrapHeaders`, `bootstrapHeadersHelper`, or both. The mode has no browser step and no per-user sign-in, so the response cannot vary by signed-in user unless the headers identify one.